The operator's scope test is one of the tests for accepting grants, and it belongs to the person who operates a self-hosted Claude Managed Agents deployment. When the authorization server for the deployment's workload authorization grants is a Keycloak realm, the scope that the test adds is `roles`. The test passes only if that scope gets `invalid_scope`.